**Q: Our job is running tests for several components that don't depend on each other. I figure parallel subagents could speed that up considerably. Do I have that right?**

You do. Anthropic's January 23, 2026 article "Building multi-agent systems: When and how to use them" says parallel subagents can provide substantial speedups when tasks naturally decompose into independent pieces. Tests for multiple components is one of its two examples, and research across multiple sources is the other.

The condition is independence: the pieces must separate naturally. The same article notes the costs as well. Multi-agent systems typically consume 3 to 10 times more tokens than single-agent approaches for equivalent tasks, and they often take longer overall than single-agent systems because total computation rises.